Only the Google Workspace or Cloud Identity administrator can lift a block that Google places on the Claude Console of Claude Models on Google Cloud (Anthropic managed), and they do it by allowing the app. Google treats the Console as a third-party app. A blocked person might see a note from the administrator or an option to request access. The block is recognizable as a Google page titled "Access blocked", with an error code such as `access_not_configured` or `admin_policy_enforced`.